The developer of a theater's rehearsal-notes app treated live typing as a setting to flip once. The first page load asks for it, and later loads open a plain stream to the same session. After any refresh, notes arrive only as whole blocks.

In Claude Managed Agents (beta), live text previews are called event deltas, and the `event_deltas[]` parameter that enables them applies per connection, not per session. One connection opting in does nothing for other connections to that session. A connection without the parameter carries buffered events such as `agent.message`, with no `event_start` or `event_delta`.

The fix is to pass it on every stream that should show previews. In the Python SDK:

```python
with client.beta.sessions.events.stream(
    session.id, event_deltas=["agent.message"]
) as stream:
    for event in stream:
        if event.type == "event_delta":
            print(event.delta.content.text, end="")
```

Connections that skip previews still receive a complete, correct stream.